Hana, a marketing coordinator, hears that her employer is deploying Claude through its own cloud provider. She worries it will be a bare chat box that cannot read her spreadsheets, build a presentation, repeat a weekly job or work in Japanese.

The deployment is Claude Desktop on third-party (3P), which routes model inference through a provider the organization configures, and its everyday-work features go well beyond chat. They are Chat, the Claude tab, Projects, Artifacts, Design and Slides, Memory, scheduled tasks, code execution for analysis, file access, upload and export, global languages, and Auto mode in the Claude tab.

Some carry limits or need setup. Scheduled tasks need the device to be awake, for example, and Auto mode in the Claude tab requires an administrator to set `autoModeEnabled` to `true` and a model that supports it.